Hiro volunteers as webmaster for a professional association and has two complaints in his inbox. An old members' page that nobody has updated no longer lets anyone into calls, and a latecomer cannot open a webinar that has already finished. The logs show codes `10000` and `13208`.

Both appear in the Zoom Meeting SDK Web error reference of the Zoom plugin, in Anthropic's knowledge-work-plugins repository. Code 10000 is SDK_VERSION_UNSUPPORTED: the SDK version is no longer supported, and the solution is to upgrade to the latest SDK version. Code 13208 is UNABLE_JOIN_ENDED_SIMULIVE: the webinar, of the simulive type, has ended, and an ended simulive cannot be joined.

Hiro can repair the first problem by upgrading the SDK on the members' page. For the second, he tells the latecomer that the session is over and can't be joined.